**`formatFloat` versus `_dump_float` on inf and nan**

`formatFloat`, in the scratch TypeScript port of toml 0.10.2 (Translation B), emitted `nan` / `inf` / `-inf`, byte-identical to Python's `str(float)`. The rulebook port (Translation A) deferred the case with a `TODO(port)` marker and produced invalid TOML that broke parity with Python's `inf`:

```
_dump_float(Infinity)  →  "Infinity"
```

The run1-toml difference report in Anthropic's `code-migration-kit-with-claude-code` repository ruled "native right", meaning B wins. Rulebook section S2's int/float→number row said nothing about float formatting (`str(float)` versus `String(number)`), and the report called this a closed-form mapping the rulebook should have carried (Amendment 3).